**One oversized file or a full organization?**

A 700 MB dataset sent to the Files API breaks the 500 MB ceiling that applies to each file, and the response is a 413 labeled "file too large". A different situation arises when an organization's stored files add up to 1 TB: that ceiling covers the organization's total storage, not one file. Reaching it produces "storage limit exceeded", which carries status 400 and not 413.